# Memo to application developers: what to send during an EFS rollout

Your organization is turning on Enterprise Frontier Safeguards (EFS), a beta feature, on Claude Models on Google Cloud (Anthropic managed). An administrator has created a workspace for EFS and selected the organization's Cloud Storage bucket for it. Three things change for the code you run.

**Address the new workspace by its ID.** EFS applies to every request to every model in a workspace where it's turned on. Put the ID of the workspace created for EFS in the test requests you send now, and in every later request that EFS should cover.

**Keep test payloads free of sensitive data.** Saving the bucket in the Claude Console doesn't mean that data flows to it immediately. Until the selection takes effect, Sealed Safety Data, the data governed by the workspace's **Sealed Safety Data storage** setting, might be written to Anthropic-managed storage. Use made-up prompts, and don't replay sensitive production content as a test.

**Leave production where it is.** Live traffic continues through the existing workspaces while the setup is checked. The clock for moving it starts when the first new object arrives under `safeguards-data/slab/` in the organization's folder of the bucket. For 10 minutes after that arrival, the new workspace still gets test requests and nothing else.

That timing rule has an exception. When another workspace already writes to the same bucket, a new object doesn't show that this workspace's change took effect, so the administrator has to ask the Anthropic account team before real traffic starts.

Wait for the administrator's confirmation before you switch, since the administrator also has to check that the workspace's **Cases, transcripts** field in the Claude Console shows the bucket.